The `meeting:read:` scopes for Zoom Realtime Media Streams (RTMS) are four scopes that a Zoom General App needs when it uses RTMS for meetings. They cover meeting audio, video, transcript and chat. As the `zoom-rtms` skill in the partner-built Zoom plugin (anthropics/knowledge-work-plugins) describes it, they are added under Scopes -> Add Scopes after a search for "rtms".

```
meeting:read:meeting_audio
meeting:read:meeting_video
meeting:read:meeting_transcript
meeting:read:meeting_chat
```